**We may move off the direct Claude API to a cloud provider. I remember structured outputs being limited or in beta there. Is that the case?**

No. Structured outputs, the feature that has Claude respond in JSON following a schema you supply, are stable on each of these platforms:

- Claude API
- Amazon Bedrock
- Amazon Bedrock (bedrock-runtime)
- Claude Platform on AWS
- Claude Models on Google Cloud (Anthropic managed)
- Claude Models on Google Cloud (Google managed)
- Microsoft Foundry

Both Google Cloud variants are covered, as are both Amazon Bedrock entries. Platform support is only one condition, because structured outputs also have a list of supported models. Check that the model you plan to use is on it; `claude-opus-5-6` and `claude-sonnet-5-6` are two that are.